Claude Ship launched on November 23, 2026 with a credit offer from Anthropic. Eligible Claude Enterprise organizations could claim at least $10,000 in Claude Ship credits toward the product, which reviews, fixes, and approves pull requests. The deadline to claim is January 15, 2027, the credits are to be used within 30 days of claiming, and terms apply.